**Letting each analyst sign in personally**

Fatima wants the analysts at her market research agency to use Claude under their own identities, with no AWS tools on their laptops. AWS sign-in fits: Claude Desktop on 3P (19.9903.0 or later) signs people in to Claude Platform on AWS through IAM Identity Center. With **Credential kind** set to **Interactive sign-in**, she fills in four fields besides **Workspace region** and **Workspace ID**:

- **AWS SSO start URL** (`inferenceBedrockSsoStartUrl`) is the AWS access portal's address, such as `https://d-xxxxxxxxxx.awsapps.com/start`.
- **AWS SSO region** (`inferenceBedrockSsoRegion`) is the region where IAM Identity Center is turned on.
- **AWS SSO account ID** (`inferenceBedrockSsoAccountId`) is the account's 12-digit ID.
- **AWS SSO role name** (`inferenceBedrockSsoRoleName`) is the permission set's name, such as `ClaudeInference`.

The SSO region can differ from **Workspace region**, so Fatima looks it up before entering it. She also adds at least one model under **Models**.